**Design note: geographic control on Claude Models on Google Cloud (Anthropic managed)**

This note covers a service that calls Claude through Claude Models on Google Cloud (Anthropic managed) and chooses where inference runs using `inference_geo`, the data residency parameter whose values are `"us"` and `"global"`.

*API choice.* The service uses the Messages API. On this platform it is the only API listed for data residency; Managed Agents has no listing here, unlike on the Claude API and Claude Platform on AWS, where both APIs are covered.

*Where the setting lives.* In general, the Messages API accepts a geography in two places: on each request, or as a default for the workspace. This platform removes control over the second place. The workspace's inference geo settings cannot be configured, and neither can workspace geo, the setting for data storage at rest and endpoint processing. The service therefore includes `inference_geo` in each request where it wants a particular geography.

*Eligible models.* The service may choose Claude Haiku 5.5; Claude Sonnet 4.6, 5, 5.5 or 5.6; Claude Opus 4.6, 4.7, 4.8, 5, 5.5 or 5.6; Claude Fable 5, 5.1 or 5.2; or Claude Mythos 5, 5.1 or 5.2.

*Excluded model.* Claude Mythos Preview is left out of the plan. Its data residency support is listed for the Claude API alone, so it appears neither here nor on Claude Platform on AWS.